A company whose infrastructure runs on Google Cloud has a choice of two offerings when it adopts Claude Haiku 5.5. Their names differ by who is listed as the manager, Google or Anthropic, and both accept `claude-haiku-5-5` as the model ID. The full names are Claude Models on Google Cloud (Google managed) and Claude Models on Google Cloud (Anthropic managed).